# Design note: where an S3 customer-owned storage setup depends on its KMS key

**Scope.** Amazon S3 buckets used as customer-owned storage with Enterprise Frontier Safeguards (beta) on Claude Platform, managed through the Admin API. The bucket's default encryption key is tied to three parts of the setup, and a move to a new key touches each one.

**IAM roles.** Anthropic works in your account by assuming roles. Every one of them needs permission to use the new key, with `media-erasure` as the single exception. Two roles, `transcripts` and `review`, also name the key in their write conditions, and the change has to reach those conditions.

**Key policy.** S3 Inventory delivers daily reports, and it can do so only if the key's policy permits Amazon S3 to call `kms:GenerateDataKey`. The key policy in the setup file shows how this is granted, and the new key's policy needs to grant it as well.

**Bucket default encryption.** The setting refers to the new key by key ARN. The requirements on a bucket key created with your own tooling apply to the replacement too.

**Constraint on tooling.** These edits are the path for roles you created yourself. Anthropic's CloudFormation template and its Terraform file each configure the roles around one key, with no supported route to a different key.

**Constraint on role names.** Where roles have fixed names, `anthropic-efs-ingest` for example, re-registering the same bucket after a key change is the wrong move. Create a new bucket using the setup file.